**Working with files from a Claude Code mod**

*New to mods here. How do I read or write a file, and if I pass a relative path, what is it relative to?*

Use `$.fs`, the file namespace of the mods API (the `$` object each hook gets as its first argument). Its methods for files and directories are `read(path)`, `write(path, text)`, `exists(path)`, `stat(path)`, and `list(path)`.

```javascript
on('session.start', async ($, e, next) => {
  await $.fs.write('notes.txt', 'Session started')
  return next(e)
})
```

A relative path like `notes.txt` resolves against the session's working directory. When the hook is handling a subagent's event, it resolves against that subagent's working directory instead. Relative paths in `$.process` follow the same rule.